**I defined a custom tool that looks up orders. After the server allows a call, who actually performs the lookup?**

Your application does. Custom tools in Claude Managed Agents are handled by you, so `evaluated_permission: "allow"` on an `agent.custom_tool_use` event is a go-ahead: the call is yours to run, and it has not been executed for you. The sequence is to read the event's `evaluated_permission`, perform the order lookup if the call is allowed, and send the output back in a `user.custom_tool_result` event. This differs from an `agent.tool_use` event for a built-in tool, where `"allow"` reports a call that ran. Note also that some `agent.custom_tool_use` events omit `evaluated_permission`.